**"Sign in with your Console account" under `/login`**

"Sign in with your Console account" is a keyless sign-in option in Claude Code, reached through `/login` → Anthropic Console. Version 2.1.243 added it on August 25, 2026, marked as recommended and placed alongside the choice to create an API key. It gave organizations that don't allow API keys a way to sign in.